Woken by an alert at night, a database administrator opens the incident thread and finds a long write-up from the team's bot. She only needs to know how far the damage spreads and what fix is suggested, and she would like to know where to look.

In Anthropic's oncall-kit, every diagnosis from the Claude on-call agent follows one fixed order:

1. What's happening
2. Root cause, with a confidence level
3. Blast radius
4. Proposed fix
5. What was ruled out
6. "Would change my mind"

Because `ONBOARD.md` says the shape is the same every time, she can jump to the third and fourth parts for reach and remedy. The root cause carries its confidence level, and the closing "would change my mind" line names what to check if she doubts the conclusion.